# Questions and Answers: Requesting and Sending a Sell-Side Teaser

These answers describe the `teaser` skill in the Investment Banking plugin, published in Anthropic's anthropics/financial-services repository on GitHub. A teaser is an anonymous one-page summary of a company in a sell-side M&A process.

**Which words bring the skill into play?**
Its description lists five triggers. Three include the word itself: "teaser", "blind teaser" and "draft teaser for sell-side". The other two are "anonymous profile" and "one-pager for process".

**What files does it produce?**
Two are standard and one is optional. The standard pair is a cleanly formatted, one-page Word document (.docx) and a PDF version, which is the one intended for distribution. The optional file is a PowerPoint version consisting of a single slide.

**Should a short draft be padded with more material?**
The skill's notes point the other way. They hold that the teaser exists to generate interest rather than to close a deal, and they call for keeping it tight and compelling. In the skill's words, "Less is more — a good teaser makes buyers want to sign the NDA to learn more." The NDA is the non-disclosure agreement.

**Can the draft go straight to buyers?**
No. The instruction is "Always have the client and legal review before distribution," so both reviews come before any buyer receives the page.

**Why keep a list of recipients?**
The skill directs the banker to track who receives the teaser because that record becomes the outreach log for the sale process.